**From agent design to deployment on DataRobot**

Five activities on an AI agent bound for DataRobot share one skill: design, building, coding, simulation and deployment. Predictive models are outside its stated scope. A request that brings up `agent_spec.md`, `dr-assist`, a dress rehearsal or a swarm is among those the skill is written to answer, and so is one that uses the skill's own name. That name is `datarobot-agent-assist`, and the skill ships in the Claude marketplace plugin DataRobot Agent Skills.